**Getting a 400 from the Safety Cases list on the second night. First night was fine.**

*The job saves `next_page` when it exits and sends it as `page` next time, along with a newer `updated_at[gte]`.*

The saved `next_page` is the cause. In Claude Platform's Safety Cases API (beta, under the Compliance API), that value works only within the one list result that produced it. The API refuses it with a 400 error when the filters or the order differ, and your newer `updated_at[gte]` is a different filter.

Discard `next_page` when a run ends. Between runs, store the largest `updated_at` that you have read, send it as `updated_at[gte]`, and start the new list without `page`.